# Questions and answers: what Claude knows, and where Claude Academy explains it

**Where does Claude's knowledge of the world come from?**
There are two origins. A piece of knowledge was either baked into the model during training or is part of the current context. Those two cover everything Claude knows about the world.

**What does an AI know about a person who shares private details with it?**
Claude Academy treats this in "What does AI know about me?", part of "Learning the basics" in the "How AI works" collection. It begins with the observation that people sometimes bring AI matters they would not broadcast: medical questions, money worries, or an email they are nervous to send. It then addresses what the AI actually knows once it has been given those details.

**Which item describes the limits of large language models more generally?**
"AI capabilities and limitations," in the same collection, aims at an accurate mental model of what these models can and cannot do. Knowledge is one of its topics, alongside next-token prediction, working memory, steerability, and context limits.

**How can someone learn to notice hallucination?**
"Why do AI models hallucinate?" offers tactics for spotting it in conversations. It also sets out what AI researchers mean when they use the term for AI models and why hallucination may occur.